**How long an organization owns a Slack workspace in Claude Tag**

An organization's hold on a Slack workspace and its channels lasts while one link stays active. That same link gives the workspace its Claude Tag settings record, a step known as setup. With a Slack Enterprise Grid, setup follows a short time later and covers up to 200 of its workspaces. The link is the connection that an organization owner makes in claude.ai, and it determines what counts as yours in the Claude Tag API, a beta limited to Claude Enterprise organizations.